**Mentoring conversation: before the first line of a Claude integration**

*A junior engineer has been asked to add product-review summaries to a shop's back office using the Claude API.*

**Junior:** Where does a project like this even begin?

**Mentor:** With three moves. You choose a model, you pick how you'll build, and you install an SDK. The "Start building with Claude" entry point at https://platform.claude.com/docs/en/home is organized around exactly those.

**Junior:** I was leaning toward Claude Sonnet 5.6, ID `claude-sonnet-5-6`. It lists at $2 per million input tokens and $10 per million output tokens. Can I budget from that?

**Mentor:** Treat those as base rates. Complete pricing lives at https://platform.claude.com/docs/en/about-claude/pricing, and it includes batch discounts and prompt caching rates. Read them before you hand anyone an estimate.

**Junior:** A colleague quoted me one cache-read price for all of Claude.

**Mentor:** No single figure holds. Cache reads are priced differently from model to model, so find the rate for Claude Sonnet 5.6 itself.

**Junior:** My manager also asked whether the model could disappear on us.

**Mentor:** The Model deprecations page answers that. For every Claude model it states the lifecycle status and the retirement commitment. Claude Sonnet 5.6 is committed to retire not sooner than December 21, 2027. Note the wording: that is the earliest possible date and not a scheduled shutdown.

**Junior:** Does status vary by platform?

**Mentor:** It can. A retired model may still be available on other cloud platforms. Claude Sonnet 4.5, for example, is retired except on Amazon Bedrock (bedrock-runtime).